Reading a help article about Claude and still stuck? There is no need to go back to the Claude or Console menus to ask a question. Anyone logged in to a Claude account or a Console account, whatever its type, can begin a chat with the AI support bot Fin right from the article. The support messenger opens from the icon at the lower right of any Help Center page.